**Q: scANVI needs every cell annotated, right? Only some of mine have cell types, so I assume I'm limited to scVI.**

No, partial annotation is enough. The scRNA-seq integration reference in the scvi-tools skill of Anthropic's bio-research plugin says scANVI needs cell type labels but marks partial labels as OK, and it suggests scANVI when you have partial or full labels and want better preservation of biology. scANVI is an extension of scVI that adds cell type labels for that purpose. scVI itself needs no labels, and the reference positions it for exploratory analysis or for cases where no labels are available. With some cells annotated, scANVI is open to you.